`$.session.send({ to, text })` is the mods API call with which a Claude Code mod sends a plain-text message, making the same delivery as the SendMessage tool. The `to` value depends on the recipient. Use `{ sessionId }` for another of your sessions. Use `{ agentId }`, with an id taken from `$.agent.list()`, for one of this session's subagents or a teammate in its agent team. To answer the sender of a message you received, pass the string address that message came from.

```javascript
await $.session.send({ to: { sessionId: e.args }, text: 'Status? One line.' })
```

In this example, `e.args` is a session id typed after a command name.